**I've been digging through the billing page on claude.ai for my Ultra plan's monthly API credits and can't spot them. Where are they hiding?**

They're shown in the Claude Console. Monthly API credits, which are offered for Claude Max, Ultra, and Team plans, appear in the Console organization that's linked to your plan. Open that organization in the Claude Console and go to Settings > Billing, where all of its credits are listed with their amount and expiry date. The matching page names can mislead you: Settings > Billing on claude.ai is where you open subscription invoices and update your payment method, while Settings > Billing in the linked Console organization is the place to check your credits.